Someone who wants to inspect how each eval case scored after running `/claude-api build-eval` should open the HTML viewer rather than read raw JSON. The raw output, `results.jsonl`, is only an implementation detail of the eval. What the workflow delivers is the rendered report, where case-by-case detail can be browsed, and its path is `.claude/hillclimb/<flow>/report.html`, with `<flow>` naming the flow being evaluated.